A new estimator watches Claude draft a model of a customer's housing and then sees the work halt before any time figures appear. He wonders whether something broke. Nothing did. In the Claude for Manufacturing plugin's rfq-to-quote skill, step 8 is Gate 3, and Claude is told to stop there and announce the stop. The wording given is: "Paused at Gate 3, step 8. The model for line 1 is built and drafted below. Confirm or correct it; hours are derived from what you confirm." The reason is in that last clause. The geometry estimate is always emitted as `draft`, and hours come from whatever the estimator confirms. His next move is to review what is shown and either confirm it or supply a correction.